**Four misconceptions about Linked billing usage reports**

With Linked billing, part of the Claude Platform OAuth Beta Service, a customer's Claude organization can pay for requests that your app makes. Each customer has a user profile in your organization, and the Usage and Cost Analytics API reports usage per profile. Four assumptions about that data are wrong.

**"The report only shows requests my organization paid for."** It shows both kinds. Requests billed to the customer and requests billed to you are all counted, matching how the Claude Console counts them.

**"Every profile appears, with zeros if it was idle."** When you group by `user_profile_id`, a profile gets a row only if it had usage in the requested time range. An idle customer is simply absent.

**"A null `user_profile_id` means corrupt data."** That row is expected. It collects usage that named no profile, together with usage metered outside requests, such as code execution container time.

**"I can filter by payer."** The API offers neither a filter nor a field for who paid. The cost endpoint gives you two fields to compare instead. `list_amount` is the request's list price whichever party paid. `amount` is 0 for a request the customer paid for, and for a request you paid for it is your cost, the same measure as **Your spend** on the Console's User profiles page.

From those two fields you can make an inference: when a row has `amount` at 0 and `list_amount` above 0, the customer usually paid for everything in it. The pattern holds usually, not always, so present it as a likely payer.